A project standardized on Sonnet can use remote Model Context Protocol (MCP) tools from the Messages API with `claude-sonnet-4-6`, `claude-sonnet-5`, `claude-sonnet-5-5` or `claude-sonnet-5-6`. One standardized on Opus can choose among `claude-opus-4-5-20251101`, `claude-opus-4-6`, `claude-opus-4-7`, `claude-opus-4-8`, `claude-opus-5`, `claude-opus-5-5` and `claude-opus-5-6`. These are the models of the two families that the beta MCP connector supports.